A code-review tool runs two environments of self-hosted Claude Managed Agents on Google Kubernetes Engine (GKE), one for backend repositories and one for mobile. Months ago, someone set an API version by hand in one configuration file and pinned image versions in the other. The cluster now serves both Agent Sandbox APIs, and the team wants those files ready before upgrading any chart.

Step 2 of the move from `v1alpha1` to `v1beta1` covers this. In each environment's sandbox values file, `cma-values.yaml`, the team does two things:

- It removes `gke.sandboxAPIVersion` if it was set.
- It checks that any `image.tag` or `image.references` matches the server's release.

Both environments get the review, since each has its own values file. The next step passes the edited file to `helm upgrade` with `-f cma-values.yaml`, so the edits have to be in place before that command runs.